**Finding a record of prompts and permission decisions**

Someone looking for what a user typed, how Claude replied, which inputs went to tools, what those tools returned, and which permissions were decided should look on the user's own disk. In Claude Desktop on Claude for Government, sessions in Chat and in Cowork store these details in a local audit log, and Claude Desktop never sends that file from the device.